Customer testimonials on a bike shop's website are assembled by Claude and passed to a publishing tool. Some published blurbs end just before a quoted remark, yet the Python service's error log is empty.

The tool sets `eager_input_streaming: true`, so the Claude API streams its input without validating it. Both the Python and TypeScript Claude SDKs collect the fragments (`partial_json`) with a tolerant partial-JSON parser. An unescaped inner quote ends the string early, and trailing garbage is dropped:

```
{"blurb": "One rider said "best fitting ever" and", "rating": 5}
```

Input like this often comes back as a silently truncated object instead of raising an exception, which explains the quiet log. A `try`/`except` alone is therefore not a detector for bad input. The service should validate the parsed object against the tool's schema before publishing, and run the tool only when `stop_reason == "tool_use"`.